Halfway through a long Slack thread about vendor invoices, Amara, an accounts payable specialist, decides Claude should always list totals first. She adds that rule to the channel's standing guidance, saves it, goes back to the same thread, and is unsure whether this is the right place to test it.

With Claude Tag, Claude in Slack, saving the **Channel instructions** field on a channel's Configure page applies the change to new sessions started in that channel. Claude reads this field in every new session there. The conversation Amara already had going began before she saved, so it isn't the test to rely on.

To check her rule, she should start a fresh task in the channel by tagging Claude in a new thread and look at that reply. Saving the field requires being signed in to her Claude organization on claude.ai, with editing not restricted by an admin.